How does an existing worker acknowledge items, send heartbeats and return tool results? If you are building a custom self-hosted worker for Claude Managed Agents (beta), read the SDK implementations in the `anthropics` GitHub repositories. For Go, open `lib/environments` in `anthropic-sdk-go`. TypeScript's version is under `src/lib/environments` in `anthropic-sdk-typescript`. The Python code is at `src/anthropic/lib/environments` in `anthropic-sdk-python`.